**Shutting off Claude Code Review entirely while keeping the repository list**

An organization can turn off Claude Code Review everywhere and resume later, because the list of repositories is kept while the feature is off. Billed reviews can still occur during that time if a Claude Approvals policy file in a repository starts them. The single control for this is on claude.ai: go to **Organization settings > Claude Ship** and turn off the switch under **Review**, the same switch used to turn Code Review on.